**Switching projects without losing the conversation**

Partway through a Claude Code session, you may want Claude based in another directory altogether, with the chat history intact and that directory's `CLAUDE.md` loaded. Adding a directory won't do this, because it only places a folder alongside the existing one. Relocating the primary working directory is the job of `/cd <path>`. Expect a workspace trust prompt if the destination is new to you, and to return to the session afterward, use `--resume` from the destination directory.